**Q: Between an env var, a browser sign-in and a couple of profiles, I've lost track of what the `ant` CLI is authenticating with. Can it tell me?**

Run `ant auth status`. It reports which credential source the Claude Platform CLI chose (the API key environment variable, an OAuth sign-in, federation, Google Cloud, or a profile). It also prints the active profile, the workspace that the active token is scoped to, and where the configuration lives:

```text
Active profile:  default
Config dir:      ~/.config/anthropic
Profile config:  ~/.config/anthropic/configs/default.json
Credentials:     ~/.config/anthropic/credentials/default.json
```

This is the command to reach for when a workload ends up with an unexpected credential or workspace.